The static prefix of a Claude prompt is the reusable part that stays the same across requests, and the varying suffix is what follows it, such as timestamps, per-request context or the incoming message. For prompt caching, place the static prefix at the beginning of the prompt. Then set the cache breakpoint, the `cache_control` marker, on the final block of that prefix, the last one that is identical in every request. The varying block should not carry the breakpoint.